**I built an eval for a colleague's Claude app. Do they really need to read the test inputs, or is a summary enough?**

They need to see the actual inputs, all of them, not a summary. The owner's sign-off on the inputs is what makes them trust the final number. Skip it and you get an eval that is technically runnable and practically ignored. Ask them to skim the set and answer three things: whether the inputs represent what the app really sees, whether obvious cases are missing, and whether any cases don't matter. Wait for a yes before moving on. If the reply is "mostly, but...", fix the objection and show the set again. For a set well past a hundred cases, have them read a stratified sample and cover the rest with programmatic checks.